**Q: I do a lot of estate planning, and I've heard that numbers coming from Wealth.com inside Claude can be traced to the original paperwork. Is that actually what Wealth.com claims?**

Yes, that is Wealth.com's claim. In Anthropic's Claude for Financial Advisors announcement, the company described itself as the system of record for the estate and tax positions that advisors' clients actually have. It said that inside Claude this record can answer questions directly, with every figure tracing back to the source document that produced it. Wealth.com's reasoning was that estate and tax are the layers of a client's plan that have to be exact. Anthropic says the Wealth.com connector gives Claude trust and will summaries, tax return insights and the full balance sheet.